**Audit found two culprits: a lossy round trip through our own message types, and a tool list that grows when a plugin connects. Rip both out?**

First ask whether each edit is intended. On Claude API models with preserved thinking, such as Claude Fable 5.2, both rewrite content already sent and so invalidate the later thinking blocks. An accidental edit is simply removed from the harness, and a round trip that alters messages without anyone intending it belongs in that group. A deliberate edit serves a purpose, like making a plugin's tools available mid-conversation. That behavior stays but is re-expressed in an append-only form, where new information is added without touching earlier content. Anthropic's own agent products use these same shapes.